**Rolling out inbox help for a busy sales team**

Sales reps at a packaging supplier return from trade shows to hundreds of unread messages. They skim long threads, reuse canned replies that sound stiff, and trade emails to find a free slot. They ask Dana, the IT administrator, for something better.

Claude for Outlook matches the request. As the Outlook add-in in Claude for M365, a set of Claude-powered add-ins for Microsoft 365 apps, it can triage the inbox, draft replies in the user's own voice, summarize threads, and find meeting times. A rep could open a twenty-message thread, ask Claude for a summary, and then ask for a reply draft.

Dana has one task to finish first. An admin must complete a one-time Microsoft Graph consent before Claude for Outlook is deployed, so that step comes ahead of the rollout to the reps.